Seven key scopes matter when authorizing access to the main Zoom MCP (Model Context Protocol) server. Two concern cloud recordings (`cloud_recording:read:list_user_recordings` and `cloud_recording:read:content`), two concern meetings (`meeting:read:search` and `meeting:read:assets`), two concern docs (`docs:write:import` and `docs:read:export`), and one is `ai_companion:read:search`. These are MCP-specific granular scopes that differ from Zoom's older broad REST scopes, as stated in the `zoom-mcp` skill of the Zoom plugin for Claude.